**Q: We provision a set of skills for our staff in Claude for Word and Excel. I'd like to stop people from making their own, but won't disabling skills also break the ones we ship?**

It won't, because the control covers authoring only. Add the `skills.authoring` slug to `disabled_features`, the configuration key that turns off individual features in the Claude for M365 add-ins. Users are then blocked from creating, editing, and uploading skills. Running admin-provisioned skills is unaffected, so the ones you ship keep working.

To apply this to everyone, set it as a manifest parameter:

```text
disabled_features=skills.authoring
```

If only some users should lose authoring, return `disabled_features` from a bootstrap endpoint as a JSON array and include the slug for those users.